The 1-hour cache duration is the longer of two TTLs (time-to-live settings) in Claude API prompt caching; the other, 5 minutes, is the default. It exists for workloads where 5 minutes is too short, and it comes at additional cost on writes. On Claude Sonnet 5.6, a 1-hour cache write is $4 per million tokens (MTok), a 5-minute cache write is $2.50/MTok, and base input is $2/MTok.